Subsessions get two classes among the helpers of the Zoom Video SDK for Windows: a manager, `IZoomVideoSDKSubSessionManager`, and a helper, `IZoomVideoSDKSubSessionHelper`. According to the partner-built Zoom plugin's reference in anthropics/knowledge-work-plugins, network connection is covered by `IZoomVideoSDKNetworkConnectionHelper` and CRC by `IZoomVideoSDKCRCHelper`. Live transcription maps to `IZoomVideoSDKLiveTranscriptionHelper`, real-time media streams to `IZoomVideoSDKRTMSHelper`, and incoming live streams to `IZoomVideoSDKIncomingLiveStreamHelper`. For RTMP live streaming, the class is `IZoomVideoSDKLiveStreamHelper`.